**Worked example: moving three instructions out of CLAUDE.md**

Suppose a team's CLAUDE.md, the file that Claude Code keeps in context for the whole session, contains three items: a line asking Claude to run prettier after every edit, a release checklist, and a line forbidding a certain command. Anthropic's June 18, 2026 article "Steering Claude Code" pointed to a different home for each.

**The prettier line.** This has the form "every time X, always do Y". The article advised turning it into a hook in `settings.json`, a handler that fires on an event such as a file edit. In its words, "The model choosing to run a formatter is different from the formatter running automatically."

The hook's type matters. Types include command, HTTP, mcp_tool, prompt and agent, and every one is triggered deterministically. Only the first three also execute deterministically. Prompt and agent hooks rely on Claude's judgment, not a set of rules, to determine their output. A command hook therefore suits the formatter.

**The release checklist.** Procedural instructions, which also include deploy workflows and review processes, belong in a skill, a folder of instructions loaded when invoked. Claude Code ships with skills and also supports custom ones, so the team can write its own.

**The forbidden command.** According to the article, a "never do this" line is the wrong tool if the action absolutely must not happen. Claude follows such a line most of the time, yet pressure, a long session, ambiguity or a prompt injection in an accessed file can cause a failure. The team needs a deterministic guardrail, enforced through hooks and permissions.